Letting an AI operate a browser involves risk even when passwords are kept from it. Two precautions apply: look at every 1Password approval prompt to see which credential Claude wants before approving its use, and read "Use Claude in Chrome safely" in the Claude Help Center ahead of any work with sensitive accounts. Both are advised for users of 1Password for Claude, the macOS Claude Desktop beta for paid plans that lowers credential exposure.